**Picking up a saved Claude Code session on a different model**

By default, a session you return to runs on whichever model it was saved with, apart from certain cases where Claude Code applies its model priority order. If the remaining work calls for another model, name it at launch. Two controls do this for `--resume` and `--continue`: the `--model` flag and the `ANTHROPIC_MODEL` environment variable.

```bash
claude --resume --model sonnet
```